**Q: We write our Claude Tag channel instructions in Japanese. My understanding is that the limit now counts characters, so we get as much room as English teams. Correct?**

Correct. The Claude Code 2.1.290 changelog changed Claude Tag's channel instructions limit to 8,192 characters instead of bytes, so that non-English text gets the same room. A character count now appears beside Save on the Configure page.

That changelog includes another Claude Tag configuration change. When you create a custom connection in an access bundle, there is an optional Path prefixes field. Filling it in lets the connection's allow rule cover only those paths instead of the whole host.